**Q: Okay, I've got my weather tool defined with the Go SDK's `toolrunner` package. What's the shortest way to let Claude use it and just get the answer at the end?**

Put the tool in a `[]anthropic.BetaTool` slice, create a runner with `client.Beta.Messages.NewToolRunner`, and call `RunToCompletion`. In the Anthropic Go SDK, the request settings go in the `BetaMessageNewParams` field of `anthropic.BetaToolRunnerParams`:

```go
tools := []anthropic.BetaTool{weatherTool}

runner := client.Beta.Messages.NewToolRunner(tools, anthropic.BetaToolRunnerParams{
	BetaMessageNewParams: anthropic.BetaMessageNewParams{
		Model:     anthropic.ModelClaudeSonnet5_6,
		MaxTokens: 1024,
		Messages: []anthropic.BetaMessageParam{
			anthropic.NewBetaUserMessage(anthropic.NewBetaTextBlock("What's the weather in Tokyo?")),
		},
	},
})

message, err := runner.RunToCompletion(context.Background())
```

Here `weatherTool` is the `BetaTool` you defined. `RunToCompletion` runs the entire conversation, tool calls included, and returns a message and an error.